Sometimes a failed eval case shows no absent fact, scoring error, harness fault, unreached content or run-to-run flip. Squeezing it into the nearest category would direct effort at a fix that may not apply. The more useful reading is that something other than the tuned part of the Claude-powered app could be limiting that group of cases. During failure categorization in a stalled `/claude-api hillclimb` loop, this is an unclassifiable failure, and it prompts an offer to change target.